Consider an application with two Claude clients, one listing three fallback models and the other listing one. If both clients use a single state object, the SDK can report that the state's index is out of bounds, because the state was shared with a middleware that has the longer list. The rule for client-side fallback, Claude Platform's beta middleware for retrying refusals on listed models, is a separate state for each client.